**Questions and answers: Anthropic, Claude and Australia's DIS Standard**

*What do the letters in "DIS Standard" mean?*
When Anthropic refers to its compliance in Australia, "DIS Standard" means the Digital Industry Standard.

*Who can raise a concern about Anthropic's compliance with it?*
Users in Australia can. Anthropic provides a reporting link for this purpose in the Claude Help Center, in an article called "Report a Concern: Australian DIS Standard compliance".

*Is the thumbs down button the only way to report content from Claude?*
No. Clicking "thumbs down" on a Claude response begins a report, but Anthropic supplies further reporting options too. The Help Center article on DIS Standard compliance links to them.

*Who is the eSafety Commissioner, and is it part of Anthropic?*
It is not part of Anthropic. The eSafety Commissioner is an independent regulator of the Australian Government, responsible for online safety. It exists to help safeguard Australians at risk of being harmed online and to promote safer, more positive experiences online.

*Does the Commissioner do anything for people who have no complaint to make?*
Yes. One of its functions is building public awareness. It draws attention to online safety issues and explains how to prevent risks, how to handle harms, and what the best pathways to support are. For more detail, the Commissioner has its own website, which the same Help Center article links to.